**Am I right that Rocket.new doesn't let users pick the Claude model?**

You are. Anthropic's case study reports that Rocket, the single-prompt website generator, made that choice deliberately. CEO Vishal Virani said: "Instead of giving a choice of model to the user and increasing the cost, we decided to use a combination of multiple models for different purposes to optimize cost and speed." The platform itself assigns each task to a model. Co-founder and COO Deepak Dhanak gave the reasoning behind it: "Not every model is good at everything." He added that after thousands of experiments, the company decided to be a deterministic platform and have an opinion about which model to use and when.